A developer builds an internal cost dashboard for a game studio that uses several Claude models. His formula applies one fixed multiplier whenever previously stored prompt text is reused, and the totals for newer models come out too high.

The price of a prompt caching read depends on the model, so the dashboard needs a rate for each one:

| Share of base input price | Models |
| :-- | :-- |
| 2.5% | Claude Fable 5.2, Mythos 5.2, Fable 5.1, Mythos 5.1 |
| 5% | Claude Opus 5.6, Opus 5.5, Sonnet 5.6, Sonnet 5.5 |
| 10% | Other models, such as Claude Opus 4.7 |

Per million tokens, that gives $0.50 on Claude Opus 4.7 ($5 base), $0.20 on Claude Opus 5.6 ($4 base), and $0.20 on Claude Fable 5.2 ($8 base).